Elapsed time, number of turns, and tokens used are the three figures a Claude Code user can watch while Claude loops toward a completion condition, such as all tests passing. They appear together in an overlay as the run goes on. That overlay belongs to the `/goal` command, which takes the condition and keeps Claude working across turns until it is met.